An in-house contracts team that needs to adjust a single setting, such as an escalation contact or a playbook position, can do so without sitting through the full cold-start setup interview again and without hand-editing YAML. In Anthropic's claude-for-legal repository on GitHub, the Commercial Counsel plugin (directory name commercial-legal) provides a skill named `customize` for this. The user passes either the name of a section of the practice profile or a plain description of what should change, and invokes the skill as:

```
/commercial-legal:customize
```